An operations manager is tired of watching estimators spend time pricing jobs that the shop floor later says it cannot make as drawn. She wants unbuildable work caught before anyone prices it.

The RFQ-to-quote chain in the claude-for-manufacturing plugin is ordered for this. Its manufacturability check deliberately runs before the bid recommendation, so a job that cannot be built as specified is caught at intake rather than after someone has priced it. The plugin's intake form contract, which defines what `customer-inquiry-intake` hands to `quote-build`, preserves the ordering by carrying `constraint_violations` alongside the recommendation they informed.

In the contract's worked example, the recommendation is `bid`, and one line of its reasoning points at the violation recorded on the same form:

```yaml
recommendation_reasoning:
  - "One tolerance is below demonstrated capability on this process; see constraint_violations."
```